**Where `session.id` is not sent**

`session.id` is the attribute that groups OpenTelemetry spans into one session in Claude for M365 (Claude for Excel, PowerPoint, Word, and Outlook). It reaches the organization's custom collector on spans, but the add-in does not pass it to the model provider, the gateway, the bootstrap endpoint, or the identity provider. Because none of those four services receives the value, their logs cannot be joined to collector spans on `session.id`.